**No reasoning, no error, and a cache miss midway through a Claude turn**

A Claude API request that delivers a tool result may succeed yet run without thinking and miss on cached messages. The API may also remove earlier thinking blocks that would make the turn invalid. These symptoms follow when the application switches its thinking configuration after the tool call but before sending the result. Since no error reports the problem, the presence of `thinking` blocks in the response is the thing to check. Each assistant turn runs under a single setting, so a new `thinking` value should wait until the tool loop ends.